**An inventory agent that keeps its reasoning between turns**

A small inventory agent calls a tool, considers the result, calls another tool, and later receives a follow-up message that depends on what it worked out earlier. Reasoning between tool calls and keeping that reasoning from turn to turn is what the Claude API's thinking feature provides, on supported models such as Claude Opus 5.5. The retained reasoning has a cost, because thinking blocks from earlier turns that stay in the context are billed as input tokens. Which earlier blocks are kept depends on the Claude model.